**A conversation about what Claude's structured outputs keep**

Two engineers were reading through a Claude API integration when the newer one asked why the word "qualified" was attached to its Zero Data Retention (ZDR) eligibility.

"Start with what the feature sends," her colleague said. "With structured outputs, you include a JSON schema in the request, and Claude's response follows it. That gives you three things to think about: the prompt, the output and the schema."

"And which of them is stored?"

"Your prompts aren't stored, and neither are Claude's outputs. The JSON schema is the only part that gets cached."

She asked how long the cache lasts.

"Up to 24 hours since last use. The period counts from the most recent time the schema was used."

"So that's the whole qualification?"

"There's one more condition. Restrictions apply to Covered Models, so the eligibility shouldn't be read as unconditional."

She scrolled to another part of the code. "This tool definition has `strict: true`. Is that a separate case?"

"That setting is strict tool use, and it falls under the same terms. It goes through the same grammar pipeline as structured outputs. For a strict tool, then, prompts and outputs aren't stored, only the JSON schema is cached for up to 24 hours since it was last used, and the Covered Models restrictions still hold."

She wrote one line in the integration notes: both features have qualified ZDR eligibility, with schema-only caching and restrictions for Covered Models.